Having noticed that the preview types all seem to start with the same word, the author of a Rust wine-pairing service goes looking for a prefixed version of the request type. The search turns up nothing, and she wonders whether to keep her old import.

The old import is the wrong one. In the Claude API Rust SDK (the `anthropic` crate, in beta), most types for beta Messages requests carry a `Beta` prefix, as `BetaMessageParam` and `BetaFallbacksParam` do. `MessageCreateParams` is an exception: its name is the same in both modules, so only the import path tells the two apart. A request bound for `client.beta().messages()` takes it from the beta module:

```rust
// For client.beta().messages()
use anthropic::types::beta::messages::{BetaFallbacksParam, BetaMessageParam, MessageCreateParams};
```

The line to remove from that code is the import of `MessageCreateParams` from `anthropic::types::messages`, which serves `client.messages()`.